**Comparison: sandboxed trader analyses and quote parsing**

Two of the trading-desk use cases in Anthropic's guide "The AI Investment Firm" differ in the tool that does the work, the material that it handles and the output that it yields. One runs a desk's standard analyses in a sandbox, and the other turns dealer and broker messages into structured data.

| | Trader analyses in a sandbox | Parsing into structured quotes |
|---|---|---|
| What does the work | Claude Code or a lightweight agent app inside a sandbox, with skills | Smaller Claude models |
| What it covers | The desk's standard analyses | Dealer runs, axes, chat and broker emails |
| What comes out | A notebook and charts | Structured quotes and market color |

In the sandbox case, traders receive the tool together with skills for the analyses that are standard on their desk. The guide gives five examples: transaction cost analysis, abbreviated TCA, along with markouts, P&L (profit and loss) explain, event studies and venue comparison. Claude is the one that produces the notebook and the charts.

Parsing starts from messages instead of from an analysis request. The guide has smaller Claude models take dealer runs, axes, chat and broker emails and convert them into structured quotes and market color. Those results go to two places, namely research and the trading desk's quote history.